# Troubleshooting: archiving a Claude API federation rule

These entries cover the Archive Federation Rule endpoint, `POST /v1/organizations/federation_rules/{federation_rule_id}/archive`. A federation rule mints OAuth access tokens for an external OIDC identity.

**The request uses an Admin API key and does not succeed.**
This endpoint does not accept Admin API keys. Authenticate with an OAuth access token that has the `org:admin` scope. Such a token comes from one of two places: the command `ant auth login --scope org:admin`, or a workload identity federation rule.

**The token has `org:admin`, yet one particular rule cannot be archived.**
Look at the `oauth_scope` field of that rule. An OAuth token lets you manage rules whose `oauth_scope` is `workspace:developer` or `workspace:inference`. A rule with any other scope may have to be handled from a Console session.

**The response has HTTP status 403.**
Read `error.details.error_code` in the response body. The code listed specifically for this endpoint is `sandbox_egress_restricted`, which arrives with status 403. The general HTTP errors that any Claude API method can return are also possible, so check the code in the body and do not rely on the status alone.

**The rule is archived, but a workload can still authenticate.**
This is expected for a limited time. Archiving halts token exchange through the rule at once, so no further tokens are minted by it. It does not invalidate tokens that were minted earlier, and those keep working until they expire.